When nobody had established, at the time of writing, that a Claude feature either works or fails on a platform, calling it unsupported would overstate what is known, and calling it GA or beta would do the same. Claude's per-platform availability therefore has a fourth status alongside GA, beta and not supported. It covers features that were not verified either way, and the word for it is "unconfirmed".